**Path parameters of Get Session Resource**

`session_id` and `resource_id` are the two path parameters of Get Session Resource, a beta Managed Agents endpoint in the Claude API. Both are strings. `session_id` identifies the session, and `resource_id` identifies the resource to fetch from it. They fill the two placeholders in the URL:

```
GET /v1/sessions/{session_id}/resources/{resource_id}
```

The session value follows `/sessions/`, and the resource value follows `/resources/`.